**Q: For table docs made with data-context-extractor, I assumed "Key Columns" is just a list of column names and that one example query is enough. True?**

Both assumptions fall short. Anthropic's data-context-extractor skill, found in the data plugin of the anthropics/knowledge-work-plugins repository, sets Reference File Standards for the company-specific data analysis skills it generates, and its table documentation standard is more specific on both points. Key Columns is meant to be a table with four pieces of information for each column: the column name, its type, a description and notes. Sample Queries should cover 2-3 common query patterns rather than a single example. These two fields sit alongside Location, Description, Primary Key, Update Frequency and Relationships.